Out of the box, a self-hosted Claude Managed Agents server on the `bedrock` provider discovers two things for itself. It gets its AWS Region from the AWS SDK's default chain, unless you name one in `inference.region` (`CMA_INFERENCE__REGION`). It also learns which Claude models Amazon Bedrock lists, which is how an agent can run on a model released later than the server. That second behavior comes from `inference.list_models` (`CMA_INFERENCE__LIST_MODELS`), whose default is `true`.